Quoting loses its starting points as data disappears. In the Claude for Manufacturing plugin, `quote-build` begins from closed-job actuals when routings are absent, and from a geometry-derived or first-principles estimate when both routings and actuals are absent. Claude is to spell out that loss of quoting rungs in a single line. Where neither a connector nor a file supplies routing data, the `routings` tab is reported missing, because a blank one suggests "this part has no operations", and `operation_actuals` is treated likewise. These instructions sit in the plugin's `data-consolidate` skill.